**Q: I assumed Claude Code Desktop ships with its own iPhone simulator. The simulator pane won't open, so is my Claude install broken?**

The desktop app doesn't include Apple's simulator tooling, so look at Xcode first. The iOS Simulator pane (public beta, macOS 15 or later) gets its simulator devices from Xcode with the iOS platform installed. Confirm that Xcode is on your Mac, that the iOS simulators are installed, and that you're on a recommended version: Xcode 26.x or Xcode 27. The pane works with either. With several Xcode installs, the pane uses whichever one `xcode-select` points at, and this command prints the selected install's Developer folder:

```bash
xcode-select -p
```